**Turning a general-purpose agent into a specialist**

To make an agent good at a particular domain on Claude Managed Agents (beta), package the workflows, background context and best practices as files that can be reused. Once these are available, the agent draws on them by itself whenever the current task calls for them. Filesystem-based resources of this kind are called skills.